Toffu is a plugin listed on the Claude marketplace. Its listing calls it an "AI marketing teammate" and says that it pulls analytics and runs ad campaigns across Google, Meta, LinkedIn and more. The plugin's tools include `query_campaign_performance` and `creative_report`, which only read data, along with `propose_change`, `apply_change` and `undo_change`, which handle changes to ad accounts.